Suppose a Model Context Protocol (MCP) feature sees so little use, judging by ecosystem telemetry or the consensus of SDK maintainers, that adoption is negligible next to its upkeep. That justifies a proposal to retire it. So does a successor feature serving the same use cases, a security, privacy, or interoperability risk with no in-place mitigation, or any other reason the Core Maintainers find appropriate. These are MCP's grounds for proposing deprecation.